`output_format={"type": "json_schema", ...}` on `client.beta.messages.create()` is 0.x code that the `anthropic` Python SDK 1.x does not accept. It has two replacements. The first nests the same dict under the `format` key of `output_config`. The second, usually the better one, calls `client.beta.messages.parse()` with the Pydantic class itself, `Order` in this example.

```python
# 0.x
client.beta.messages.create(..., output_format={"type": "json_schema", "schema": Order.model_json_schema()})

# 1.x, first option
client.beta.messages.create(..., output_config={"format": {"type": "json_schema", "schema": Order.model_json_schema()}})

# 1.x, second option
client.beta.messages.parse(..., output_format=Order)
```